**We picked Amazon Bedrock on the Connection page of the Enterprise Admin Console and gave it our own base URL. I'm new to this, so where can a developer see that Claude Code is really using that?**

Have a signed-in developer run `/status` in Claude Code and read two rows. For a cloud provider connection, the **API provider** row gives the provider's name and ends with `(chosen by your organization)`. Because you also set a base URL, check the **Bedrock base URL** row, which should display your address. Other cloud providers have an equivalent base URL row, so an organization on a different provider reads that one instead. The base URL check only matters when the organization set a base URL.